Per-message effort is a beta capability of the Claude Messages API. It lets a `role: "system"` message inside the `messages` array carry `output_config.effort`, which changes the effort level partway through a conversation. A mid-conversation system message, meaning a system entry placed in the history instead of the top-level `system` field, is therefore not limited to instruction text. Although mid-conversation system messages themselves are a stable feature, setting effort through them is still in beta.